**Crunched: an AI Excel analyst built on Claude**

Crunched is an AI Excel analyst whose customers are management consulting, investment banking, private equity and investment firms. It is purpose-built for the top 1% of Excel power users, for whom a model is either the main deliverable or the backbone of every presentation. The product runs on Claude.

Its two founders started from their own experience. Philip Borge, the CEO, and Michael Sakowski spent 10,000+ hours in Excel at McKinsey's private equity practice before building the product. Borge described what they found there: "Excel modeling is too slow and too error-prone." First Round Capital, Y Combinator, 20VC and others back the company.

The intended users set demanding requirements for the underlying model. Crunched needed an AI foundation that could handle workbooks with 50+ tabs and thousands of formulas. It also had to remain accurate on finance-specific calculations such as DCF (discounted cash flow) and LBO (leveraged buyout) modeling.

Crunched evaluated multiple large language models before settling on Claude. Anthropic's case study of the company gives three reasons for the choice: speed, accuracy on quantitative tasks, and reliable performance on complex, multi-step financial modeling workflows. The same case study reports that the engineering step was short, with Crunched implementing the Claude integration in less than a day.